`HttpResponse.ReadAsStream` was one of several client additions in version 10.0.1 of the Anthropic C# SDK, released on 2025-11-18. Next to that method, the release added support for retries, support for cancellation tokens (the .NET mechanism for cancelling an operation), and per-resource headers. On the API side, 10.0.1 also introduced a method for downloading files.